On-call engineer Bashir asks his agent to file a ticket for each unique error from the past hour. With direct tool calling, thousands of log entries would flow through the model's context.

Programmatic tool calling in a Model Context Protocol (MCP) host avoids that. After the host generates typed functions from tool schemas, the model writes one script, and the filtering happens in a sandbox. In TypeScript, where `LogEntry` has `timestamp`, `message` and `level` strings:

```typescript
const logs = await logging_getLogs({
  level: "error",
  since: Date.now() - 3600000,
});

const uniqueErrors = new Map<string, LogEntry>();
for (const log of logs.entries) {
  if (!uniqueErrors.has(log.message)) {
    uniqueErrors.set(log.message, log);
  }
}

for (const [message, log] of uniqueErrors) {
  await ticketing_createIssue({
    title: `Error: ${message}`,
    body: `First seen: ${log.timestamp}\nOccurrences: ${
      logs.entries.filter((l) => l.message === message).length
    }`,
    priority: "high",
  });
}

console.log(
  `Filed ${uniqueErrors.size} tickets from ${logs.entries.length} error logs`,
);
```

The `Map` removes duplicate messages, one ticket is filed per unique error, and only the `console.log` line returns to the model.